# Decision guide: more test cases or an edited plan?

After the first synthetic test case, the Claude Cookbook's Python recipe for prompt template test data (Claude API, model `claude-sonnet-5-5`) leaves two things in memory: `USER_EXAMPLES`, a list of example inputs, and `planning_text`, the plan Claude wrote before inventing the values. The recipe offers two ways forward.

**Generate more cases when the first one looks realistic.** The recipe appends each parsed case, a dictionary of extracted variable values, to `USER_EXAMPLES`. Because that same list goes into the next `get_test_data` call, earlier output serves as examples. With examples present, the generation prompt asks for a case from the same distribution that still differs enough to add signal.

**Edit the plan when the output needs steering.** Suitable changes include numbered lines in the documents, longer and more detailed documents, or a customer query that is more formal or less formal. The recipe makes the edit with `replace`, resets the examples and passes the plan back:

```python
planning_text = planning_text.replace(
    "each with a question and answer format",
    "each with a question and answer format and associated number.",
)
USER_EXAMPLES = []
result = get_test_data(prompt_template, USER_EXAMPLES, planning_text)
```

Read your own plan first. Its text may not match this phrase, since plans vary between runs, and in that case the `replace` arguments need rewriting.

**Where your own examples fit.** "Golden examples" are never required, and the list starts empty. If you have good values, add each as a dictionary with one key per template variable. The notebook's interactive version, commented out by default, builds it this way:

```python
example = {}
for var in variables:
    example[var] = input(f"Enter an example value for {var}: ")
USER_EXAMPLES.append(example)
```